**Q: Setup on our Claude Enterprise MCP tunnel fails because the setup token is bad. What's the fix?**

Use the repair called running setup with a new token. It covers two situations on an MCP tunnel in Claude Enterprise: the setup token is missing, or setup failed with the one you supplied. There are four stages, in this order:

1. Get a fresh setup token for the tunnel.
2. Store that token. Only Helm needs this, since Docker Compose prompts for the token when setup runs.
3. Run setup.
4. Once setup passes, revoke the token.

Argo CD and `kubectl apply` users follow the Helm instructions wherever their tool has none of its own. Research preview tunnels in claude.ai can use this procedure only on release 3.0.0 or later.